Developers who want a worked example of building a system in which Claude answers questions from a knowledge base, and then improving that system, can follow one in which the Claude Documentation serves as the knowledge base. The walkthrough covers both construction and optimization of a Retrieval Augmented Generation (RAG) system. Anthropic released it on July 2, 2024, in the Claude Cookbook under the title "Retrieval augmented generation".